**Before your send or after it**

Seen before your client sent its answer? Then a custom tool call's result came from somewhere else. Seen after? Then authorship stays open, because the call ID doesn't identify the writer. These rules hold for Claude Managed Agents (beta) sessions with async tools, where the server and the agent's scripts can also produce results. Waiting for a second copy won't help, since the calling thread's stream carries no more than one result event per call.